**Strict plugin validation stopped failing on `bin/` files in Claude Code**

Authors whose Claude Code plugin contains a `bin/` folder used to see validation with `--strict` fail, since the files in that folder produced a warning. The release of December 11, 2026, version 2.1.346, lowered that report from a warning to a note, so these files stopped causing a strict failure. The command affected is `claude plugin validate`.